**Organization use by platform**

The internal use or customer use setting records how an organization is used, and Enterprise Frontier Safeguards (EFS, beta) setup obtains it differently by platform:

| Platform | How the setting is made |
| --- | --- |
| Claude Platform | Answered in the Verification Portal's prompts |
| Claude Platform on AWS | Set by the account team or support |
| Claude Models on Google Cloud (Anthropic managed) | Set by the account team or support |

On the last two platforms, the portal doesn't ask the question. On Claude Platform, a company that selects **Customer use** can't undo that choice itself.